Setting `budget` to `null` in UpdateSession (`POST /v1/sessions/{session_id}`) removes the cost cap from a session in Claude Managed Agents (beta).

```json
{"budget": null}
```

Removal is one-way: once the cap is gone, it cannot be put back on that session. A budget can never be added after creation either, so a session that needs one must receive it at create time, on CreateSession (`POST /v1/sessions`).